**Design note: refusal handling for a self-hosted Claude Managed Agents deployment**

**Context.** Our service runs agents on self-hosted Claude Managed Agents. A safety classifier can decline a request, which the platform calls a refusal. In Managed Agents a refusal brings the turn to an end and puts the session into the idle state, so the service can't assume that an idle session finished its work.

**Fallback.** A fallback model is a second model that takes over a request that was refused. Because the deployment is self-hosted, our server is able to request a fallback model on our behalf. We will follow the Model fallback guide for the setup.

**Data types.** Our internal types for a refusal will mirror the API reference for `beta/sessions/events`, which defines two shapes:

- `beta_managed_agents_session_refusal`
- `beta_managed_agents_session_refusal_stop_details`

The `stop_details` field must be nullable in our types. Managed Agents sets it to `null` whenever a turn wasn't refused, and a type that requires an object there would reject those events during parsing.

**Detection.** One shared helper will mark a turn as refused if `stop_reason.type` equals `refusal` or if `stop_details.type` does. Every consumer of session events, including logging and the user-facing status display, calls that helper so that they all reach the same verdict for a given turn.